"Which option do I flip so it stops looking online for the server-side pieces?" Dana, who manages device configuration for a game studio, has spent an hour searching for that switch. The studio's network blocks `downloads.claude.ai`, and its programmers are about to connect Claude to Linux build machines.

No switch is needed. The studio deployed Claude Desktop on third-party (3P) with the offline installer, so the installed package already holds copies of the remote server and the Claude Code engine. Those are the two programs that Claude Desktop puts on a host for an SSH remote session, a session with a machine reached over SSH. For Linux hosts, Claude Desktop uses the bundled copies without a setting.

Dana can leave the configuration alone on this point. The bundled copies exist for Linux hosts only, because the offline installer includes neither program for macOS or Windows hosts.